**Handing a tunneled MCP server to an Owner**

Once a route exists on a Claude Enterprise MCP tunnel, an Owner or Primary Owner finishes the job in claude.ai and needs three things from you: the connector URL, the authentication settings, and the OAuth client ID if there is one. In the standard steps, the Owner fills in the URL, name, and authentication, keeps **Tunnel OAuth configuration** off, and clicks **Add**. Testing with a tool call verifies the route. The dialog is the custom connector option (type **Web**, when prompted), opened with **Add** or **Add connector** under **Organization settings > Connectors**.